`platformOverrides`, the per-operating-system object (`win32`, `darwin`, `linux`) in a Claude Desktop on 3P `managedMcpServers` entry, accepts different settings depending on the kind of entry. A local (`stdio`) entry can repeat `command`, `args`, `env`, `envHelper` and `envHelperArgs`. A remote or web search entry can repeat `headersHelper` and `headersHelperArgs`. Set `headersHelper` in an override only if the entry itself also sets it.